**The `extra_headers` argument and its client-level counterpart (Anthropic Python SDK)**

`extra_headers` is an argument to an individual call in the Anthropic Python SDK that overrides a default header for that request alone.

```python
from anthropic import Anthropic

client = Anthropic()
client.messages.with_raw_response.create(
    max_tokens=1024,
    messages=[{"role": "user", "content": "Hello, Claude"}],
    model="claude-opus-5-6",
    extra_headers={"anthropic-version": "My-Custom-Value"},
)
```

Its counterpart, `default_headers`, goes to `Anthropic(...)` and covers every request from that client, as in `Anthropic(default_headers={"anthropic-version": "My-Custom-Value"})`. Both forms might lead to incorrect types and to unexpected or undefined SDK behavior.